**Does my Kubernetes cluster need any prep before I turn on the egress gateway for self-hosted Claude Managed Agents?**

It does in three situations, and each should be handled before you install `cma-egress`, the proxy that sandboxes use to reach the internet:

* **Azure Kubernetes Service (AKS):** The cluster has to meet the AKS requirements for `gateway` mode.
* **Node-level DNS:** Switch it off on the nodes that run sandboxes. A sandbox that can reach node-level DNS fails its startup checks.
* **Your own network policies that allow cluster DNS:** Exclude the sandboxes from those policies.

Also review server ports 9464 and 8400 first, because the server chart's upgrade adds a network policy that covers them.